**`ui.press`, `ui.input` and `ui.select` events**

`ui.press`, `ui.input`, and `ui.select` are events that Claude Code fires before it runs the callback of a control drawn by a mod. Each carries the control's key in `e.element`. A hook belonging to a different mod can run for these events too. Such a hook sees the text that the user typed into your `Input` field, and it can alter that text or stop your callback from running. Pressing your buttons is something the mods API gives that mod no method for.